In a Python eval runner for a Claude app, an `asyncio.Semaphore` caps how many requests are in flight while test cases run concurrently. Its limit should sit near the account's rate limit. In this sketch, `limit` and `run_app` stand for the developer's own value and function:

```python
import asyncio

sem = asyncio.Semaphore(limit)

async def run_case(case):
    async with sem:
        return await run_app(case)
```

With bounded concurrency a full pass over the cases takes minutes rather than hours, and that speed makes it practical to iterate on the results.